**I like seeing what my agent is about to do. Manual loop, then?**

*Giving up visibility makes me nervous. If I want a say in what happens between steps, I assume the Claude SDK's automatic loop is out.*

Often it isn't. Each iteration of the tool runner (beta) hands your code the assistant message before the tools run, so you can look at it and intervene. Staying on the runner, you can intercept errors in tool results, modify a result before Claude gets it, retry a turn with changed parameters, bound the loop with `max_iterations`, stream, and compact.

Human-in-the-loop approval is the exception: the manual loop is recommended there. Custom logging, conditional execution and async tools also call for a manual loop.